# Timeline: from server startup to a rendered contact list

The sequence below follows the contact picker in the `build-mcp-app` skill (`mcp-server-dev` plugin, anthropics/claude-plugins-official). The picker is a widget, an HTML component that an MCP server serves and a chat host renders in an iframe. It reaches the host through the `App` class from `@modelcontextprotocol/ext-apps`.

**While writing the widget.** The HTML carries the comment `/*__EXT_APPS_BUNDLE__*/` as a placeholder. It must not contain `import { App } from "https://esm.sh/..."`: the iframe's Content Security Policy (CSP) would block the transitive dependency fetches, leaving the widget blank.

**At server startup.** The server locates the browser bundle with `require.resolve("@modelcontextprotocol/ext-apps/app-with-deps")` and loads it with `readFileSync`. It converts the `export{...}` statement at the end of the file into a `globalThis.ExtApps={...}` object and stores the result as `bundle`. The placeholder is then filled in:

```typescript
const pickerHtml = readFileSync("./widgets/picker.html", "utf8")
  .replace("/*__EXT_APPS_BUNDLE__*/", () => bundle);
```

A comment in the scaffold calls this bundling mandatory, since the CSP blocks CDN script fetches.

**When the iframe script runs.** It takes the class from the global that the inlined bundle defined, constructs the object, sets its handlers and connects last. Handlers have to be in place before `connect()` is called.

```js
const { App } = globalThis.ExtApps;
const app = new App({ name: "ContactPicker", version: "1.0.0" }, {});
app.ontoolresult = ({ content }) => {
  const contacts = JSON.parse(content[0].text);
  render(contacts);
};
await app.connect();
```

**When a tool result arrives.** The `ontoolresult` handler is given `{ content }`, reads the tool's JSON through `JSON.parse(content[0].text)` and passes the contacts to the widget's `render` function.